A new federation rule, the Workload Identity Federation (WIF) resource that links an issuer to a service account, cannot be created through the Claude Admin API without a workspace setting. To have the rule enabled in one particular workspace from the start, put that workspace's ID in `workspace_id`. A create request that names no workspace this way has to carry `applies_to_all_workspaces: true` instead.